No error warns a client that a refusal-fallback model is answering without the reasoning Claude Mythos 5.2 or Claude Fable 5.2 built up. Earlier-released models, Claude Opus 5.5 and Claude Fable 5.1 among them, cannot read `thinking` blocks from that pair, so the Claude API omits the blocks for the request and responds with 200 in both `prefix_mismatch_behavior` modes, `"drop_block"` and `"error"`. Routing to Claude Opus 5.6 avoids the loss, since it reads those blocks. The drop reason to watch for is `model_binding_mismatch`.